In a market research tool, a lead agent hands work to an analyst agent, which may in turn be called by other agents. The developer wants to know whose site restrictions govern the analyst's browsing, and has started writing code to pick a winner.

Claude Managed Agents (beta, header `managed-agents-2026-04-01`) picks no winner. In a multiagent session, where several agents work in threads of one session, all domain lists that apply to a thread are enforced simultaneously. These are the `allowed_domains` and `blocked_domains` lists set per tool on `web_search` and `web_fetch`. An agent listed in the `predefined_agents` list of `subagents` answers to three sets of them:

- its own `allowed_domains` and `blocked_domains`
- the lists of any agent that called it
- the current lists of the agent that the session runs

To work out what the analyst can reach, the developer reads all three sets together.